A rotation job for Claude Developer API keys needs each key's expiration in a form that a program can read. People can look at the API keys table in the Claude Console, which shows it per key. Software can ask the Admin API instead, through either Retrieve API Key or List API Keys. Both report the expiration as `expires_at`. An existing key's expiration can't be changed, so acting on that value means creating a replacement key before the old one expires.